The **Encryption keys** item in the Claude Console is what a platform waits for before using a customer-managed key with Enterprise Frontier Safeguards (EFS). It shows up on the Data retention page with **Organization** selected. Until it does, the company shouldn't register the key, be it its own or a customer's, or create the workspace. These keys are optional, and access to them can take a day longer. If the item is still absent after a day, ask the account team or contact support.